**Full role (Claude Security)**

Full is one of three roles that a member can hold on a Claude Security Project, alongside Triage and View. A member with Full can manage the Project's findings (the vulnerabilities that Claude reports), its settings, and who has access to it. People with this role can also edit the threat model and the documents on the Project's Resources tab. Claude Security scans codebases for vulnerabilities and is in beta for Claude Enterprise accounts.